# Code review: a pull request that puts Claude Code in the team's dev container

The pull request adds this block to `.devcontainer/devcontainer.json`, the file that defines the team's isolated Docker environment:

```json
"features": {
  "ghcr.io/anthropics/devcontainer-features/claude-code:1.0": {}
}
```

Its description reads: "Pins Claude Code at 1.0. Next I'll mount `~/.ssh` and our cloud credential files from the host so Amazon Bedrock works. The container makes `--dangerously-skip-permissions` safe on any repository."

**Comment 1, on the pin.** The block is correct, but the description misreads the tag. What `:1.0` pins is the install script of the Claude Code Dev Container Feature. The feature still installs the newest Claude Code, which then auto-updates in the container unless that default is changed.

**Comment 2, on SSH keys.** Please leave `~/.ssh` on the host. Mounting host secrets into the container is to be avoided, and repository-scoped or short-lived tokens are the preferred substitute.

**Comment 3, on Bedrock.** Cloud credential files should stay unmounted as well. For Amazon Bedrock, and equally for Google Cloud's Agent Platform and Microsoft Foundry, the credentials go in as environment variables through `containerEnv`, a Codespaces secret or the cloud's workload identity.

**Comment 4, on skipping permissions.** The last sentence needs to go. A dev container offers substantial protection, yet no system is completely immune to attack. Under `--dangerously-skip-permissions`, a malicious project can exfiltrate whatever is accessible in the container, and that includes the Claude Code credentials in `~/.claude`. Reword it to say that we use the container only with repositories we trust and that we monitor what Claude does.